A platform engineer at a property management firm has replaced one specialist bot, and the overall test score barely moved. She is tempted to call it done. Anthropic's guidance on folding subagents into the main agent loop recommends doing this one subagent at a time: the subagent's prompts become skills, and its API calls become MCP tools. Next, compare eval performance with and without the subagent, and use that comparison to decide which to keep. Anthropic warns against reading only the final score. Look at which individual tasks flipped. In Anthropic's own test on a sample support agent, folding one subagent into another lowered latency while breaking a process that had been passing.